**Q: I assumed Claude Cowork alone would update my spread and write the memo. Do I really have to install anything else?**

Yes, for the credit memo workflow you need two add-ins installed: Claude for Excel and Claude for Word. The opening conversation in Claude Cowork covers the ratio analysis and the policy check, and it gives you a brief to act on. Updates to the spread, meaning the cell edits in your underwriting workbook, happen in Claude for Excel with that workbook open. Drafting of the credit memo happens in Claude for Word once you open your memo template there.